**`browser_toolset_20260801` and `computer_toolset_20260801`: all or none**

`browser_toolset_20260801` (browser use) and `computer_toolset_20260801` (computer use) each behave as one unit under the Claude API's tool search, which Claude 4.5 and later models support. Two rules follow. First, `defer_loading`, set for each member tool in the entry's `configs` object, has to resolve to the same value on all enabled members. Second, once Claude discovers a deferred toolset by searching, every enabled member loads at the same moment.